When one Microsoft Foundry resource holds two deployments of Claude Sonnet 5.6, perhaps to manage separate rate limits, configurations or versions, the model ID alone cannot say which one a request is for. Foundry routes by deployment name. A deployment left at its default is named after the model ID, `claude-sonnet-5-6`, while one that you named yourself in the Foundry portal answers to your chosen name. Whichever name applies goes in the request's `model` parameter.